**Q: How do I represent the back-and-forth messages on a support ticket in the Agent SDK workshop's freeform breakout?**

They go in the ticket's `thread` array. In Anthropic's Agent SDK workshop (anthropics/agent-sdk-workshop), the freeform breakout's `support` tool category expects `tickets.json` in `02-breakouts/freeform/data`, shaped as follows:

```json
[{"id": "T-...", "customer_id": "C-...", "subject": "...", "status": "open", "priority": "...", "thread": [{"from": "...", "at": "...", "body": "..."}]}]
```

Each message inside `thread` is an object with three fields: `from`, `at` and `body`. On the ticket itself, `id` takes the prefix `T-`, and `customer_id` takes `C-`, the prefix also used for IDs in `customers.json`, the category's other file. A ticket further has a `subject`, a `priority` and a `status`, shown here as `open`.